Deletion as well as retrieval appears among the tools that connect Claude to Filevine. Taskflow buttons are named in two retrieval tools, `get_Projects_Collections_TaskflowButtons` and `get_Projects_Forms_TaskflowButtons`, and in two delete tools, `delete_Collections_TaskflowButtons` and `delete_Projects_Forms_TaskflowButtons`. A third delete tool, `delete_fv_app_tasks`, names tasks instead. All five are listed for the Filevine API Connector on its Claude marketplace page.